# How to handle a load failure in a Claude Code mod you installed

A mod is plugin code that Claude Code loads as a hooks module. When you installed one and didn't write it, some load failures are yours to fix and others belong to its author.

1. **Check how you started Claude Code.** If no installed plugin loads at all, you used `--safe-mode`. Restart without it.
2. **Answer the trust prompt.** In a directory you opened for the first time, mods stay unloaded while that prompt is unanswered. Start an interactive session there with `claude` and accept the prompt.
3. **Read the mod's line.** For a mod from a marketplace, start with `claude --debug` and search the debug log for the mod's name and `hooks module did not load:`.
4. **Fix option errors yourself.** `options do not fit plugin.json userConfig:` means a required field is empty or a value fails its `userConfig` validation, such as a number above `max`. Set or change it in the `pluginConfigs` entry of `settings.json` named at the end of the line.
5. **Send nesting errors to the author.** `the engine ran out of stack linking the file and its imports` means code nests too deeply or the import chain is too long. The author reduces nesting in the named file and the files its imports reach, or shortens the chain. `code nested too deep to scan (the parser stopped: <message>)` and `the engine ran out of stack loading the file (code nested too deep): <message>` concern one named file. They give neither a line number nor the kind of code, so the author must locate the deepest part and nest it less.
6. **Check the ending.** A reason ending in `; the version loaded before is unloaded` means no version is running. Ask the author to fix the error, then run `/reload-plugins` in the session.